`principalId`, the Object (principal) ID of a user-assigned managed identity, surfaces as the `oid` claim that an Anthropic federation rule matches in Workload Identity Federation on Azure Kubernetes Service (AKS). The identity's other ID, `clientId`, serves Kubernetes: it goes in the service account annotation and reaches the pod as `AZURE_CLIENT_ID`. Create the identity, then read the object ID:

```bash
az identity create \
  --resource-group <RESOURCE_GROUP> \
  --name claude-inference-identity \
  --location <LOCATION>

IDENTITY_OBJECT_ID=$(az identity show \
  --resource-group <RESOURCE_GROUP> \
  --name claude-inference-identity \
  --query principalId -o tsv)
```